**New session or Run now: rerunning a Claude Code setup script**

Starting a new session is the way to run a Claude Code cloud environment's setup script again after you have fixed the cause of its failure. Cloud scheduled tasks, which automate work on a schedule, via API call, or in response to GitHub events, are the exception. If the thing that failed to start was a run of a cloud scheduled task, don't start a new session. Go to the task's detail page and click **Run now**.